Seconds after sending a request, a data engineer realizes she named the wrong script, and Claude is already responding. She wants to halt it, but she sees no obvious cancel control near what she typed.

In the Claude Code extension for VS Code, the send arrow in the prompt box doubles as the control she needs. It turns into a **Stop** button under two conditions: Claude is working, and the prompt box is empty. If she has started typing a correction, she clears that text so the button appears, then clicks **Stop** to end the response.

One limit matters here. Work that Claude started in the background can keep running after she clicks **Stop**, so ending the response does not guarantee that everything Claude launched has ended too.